**Q: We have a well-tuned prompt that makes Claude cite its sources. Is there any evidence that the Claude API's built-in citations feature produces better citations, or is it just more convenient?**

There is a reported quality result. The Claude Cookbook's Citations notebook states that, in testing, the citations feature generated citations with higher recall and higher precision than prompt-based techniques. Recall here concerns how many of the citations that should appear actually do, and precision concerns how many of the returned citations are correct. The notebook names two further advantages. Prompt-based methods often make Claude output full quotes, which increases output tokens and cost, and the built-in feature will not return citations to documents or locations that weren't provided as valid sources.